**Should I subtract the overlap between Claude API savings estimates as I compute each one, or afterwards?**

Afterwards, and only once the ranking exists. A savings ceiling is the most that one cost lever, such as prompt caching or input cleanup, could save. Start by computing every ceiling unconditionally, as if no other lever were applied. Next, rank the levers by those figures. Finally, go down the list and deflate each ceiling by whatever it shares with the levers ranked above it.

As a made-up illustration, suppose lever A has a ceiling of 30% of the bill, lever B has 20%, and 15 points of B's figure claim tokens that A already claimed. A stays at 30% and B drops to 5%. Deflating this way means the shortlist's total can never exceed the bill.